Enterprise Admin Console onboarding for Claude Desktop 3P takes a user three steps:

1. Open Claude Desktop and sign in with a work email address.
2. When the app shows "Your organization's Claude settings have changed. Restart to apply them.", click **Restart**. Someone who belongs to another Claude organization and sees **Switch and restart** clicks that instead.
3. If the app asks, sign in to the inference provider or gateway.

Administrators should try the steps on a test device before sending them to users.